Pasting source files into the prompt is how an indie developer has been showing an agent her weather-station firmware, along with a calibration table. The agent needs both on disk.

Claude Managed Agents handles this with resources. A `github_repository` resource puts a repository on disk. It takes the URL, plus optional `mount_path` and `checkout`, and its token (`authorization_token`) is supplied at session setup. The calibration table is uploaded through the Files API and then attached with this shape:

```
{type: "file", file_id, mount_path}
```

Files seeded this way are read-only, so the agent can consult the table but cannot change it. The repository mount is filesystem-only as well. Opening a pull request needs the GitHub MCP server: the agent edits in the mount, pushes the branch via `bash`, and opens the PR with the MCP `create_pull_request` tool.